**Pinning an MCP tool list with `client.beta.messages.create` in Python**

`client.beta.messages.create` in the Python SDK pins a Model Context Protocol (MCP) server's tool list in two calls with the MCP connector beta `mcp-client-2026-09-15`. The first call uses an unpinned toolset and returns an `mcp_tool_listing` block. The second copies that block's tools into the toolset, so the API doesn't ask the server. This example uses Claude Opus 5.6.

```python
import anthropic

client = anthropic.Anthropic()

mcp_servers = [
    {
        "type": "url",
        "url": "https://example-server.modelcontextprotocol.io/sse",
        "name": "example-mcp",
        "authorization_token": "YOUR_TOKEN",
    },
]
messages = [{"role": "user", "content": "What tools do you have available?"}]

first = client.beta.messages.create(
    model="claude-opus-5-6",
    max_tokens=1024,
    betas=["mcp-client-2026-09-15"],
    mcp_servers=mcp_servers,
    tools=[{"type": "mcp_toolset", "mcp_server_name": "example-mcp"}],
    messages=messages,
)

listing = next(block for block in first.content if block.type == "mcp_tool_listing")

second = client.beta.messages.create(
    model="claude-opus-5-6",
    max_tokens=1024,
    betas=["mcp-client-2026-09-15"],
    mcp_servers=mcp_servers,
    tools=[
        {
            "type": "mcp_toolset",
            "mcp_server_name": "example-mcp",
            "tools": [
                {
                    "name": tool.name,
                    "description": tool.description,
                    "input_schema": tool.input_schema,
                }
                for tool in listing.tools
            ],
        },
    ],
    messages=messages,
)
```